A contractor building an importer for a call centre has a folder of recording files to send into Zoom's conversation tools, some of which he plans to send in several parts. He looks for a permission with "upload" or "file" in its name among the Zoom IQ scopes and finds none.

The upload APIs sit under the conversation write scopes instead. According to the classic OAuth scope reference in the Zoom plugin for Claude (anthropics/knowledge-work-plugins), Upload IQ file, Upload iq multipart file, and Initiate and complete a multipart upload are all associated with `iq_conversation:write` and `iq_conversation:write:admin`. A scope is the named permission that an app requests, so he picks one of these two: the first is described as "Manage your conversations information", the admin one as "Manage all conversations information". Upload IQ file and Upload iq multipart file also appear in versions marked [Deprecated].